**Building a cost model for Claude API usage. Can I treat a refusal with `output_tokens: 0` as free, and what about one that cuts off mid-answer?**

Neither is safe to count as free. A refusal is a response with `stop_reason` set to `refusal`, returned when a safety classifier declines the request, and it can come before any output or partway through the answer.

A refusal that comes partway through is billed, even though your app should discard the partial output. For a refusal that comes before any output, billing depends on the category, which is the policy area reported in the `category` field of `stop_details`. Some categories are billed even then. Your cost model therefore needs both the timing of the refusal and its category. Zero output tokens alone doesn't settle it.